Checking once a minute is a simple way for TypeScript code to wait on an asynchronous Claude batch. Each pass fetches the batch again, exits if it is complete, and otherwise prints the count of requests in processing and sleeps. The fetch is `client.messages.batches.retrieve()` from the Message Batches API, and completion is a `processing_status` of `"ended"`.

```typescript
import Anthropic from "@anthropic-ai/sdk";

const client = new Anthropic();

async function waitForBatch(id: string) {
  while (true) {
    const batch = await client.messages.batches.retrieve(id);
    if (batch.processing_status === "ended") return batch;
    console.log(batch.request_counts.processing);
    await new Promise((resolve) => setTimeout(resolve, 60_000));
  }
}
```